A bill that shows no savings across twenty calls sharing one long prefix often traces back to how the calls were launched. If all twenty left together, none of them could read what its siblings were still writing, so each was charged in full. The prefixes were identical and the `cache_control` markers were in place; timing alone caused the misses. In Claude API prompt caching, an entry opens for reads once the response that wrote it starts streaming, and requests fired concurrently arrive before that point.